Product manager Wei has a shortlist of three things his team wishes the Model Context Protocol (MCP) did differently, and engineering time to pursue just one. He would like to know which is likely to be looked at soonest. The first step in proposing a protocol change helps him decide: check the MCP roadmap and see whether the idea fits the current focus. Protocol changes go through a Specification Enhancement Proposal (SEP), and SEPs that fall within the roadmap's priority areas get expedited review. Wei compares each item on his list against those priority areas and finds that one matches. His team then raises that idea with the working group covering the area. A SEP within a priority area still needs a sponsor, either a working group or the Core Maintainers.